Enterprise Frontier Safeguards (EFS) buckets in AWS can share an account in two ways. First, one AWS account can have more than one connected bucket, with each bucket needing its own CloudFormation stack or its own Terraform folder. Second, several Anthropic organizations can use the same AWS account, with each organization needing a bucket of its own and its own KMS key. EFS is Anthropic's beta Zero Data Retention offering for Claude.